**Claude Opus 5: what the model is built for**

Claude Opus 5 is an Anthropic model on Claude Platform, built for complex agentic coding and enterprise work. Its particular strengths lie in long-horizon agentic tasks, meaning tasks in which the model works toward a goal over many steps. Prompts already written for Claude Opus 4.8 carry over: Claude Opus 5 performs well on them out of the box. The behaviors that most often need tuning include response length and progress narration.